When goods or services have arrived by the end of a period but no invoice has come in for them yet, the cost is accrued. The typical entry credits accrued liabilities and debits an expense account, except that a cost qualifying as an asset is capitalized instead of expensed. Anthropic's finance plugin, in its `journal-entry-prep` skill, calls this an accounts payable accrual and lists it among the standard accrual types for month-end close.